`respx`, `pytest_httpx` (also recognizable by `httpx_mock`), `vcr` and `MockTransport` are HTTP mocking tools tied to `httpx`. Mocks that patch `httpx` stop seeing SDK traffic once a project upgrades the `anthropic` Python SDK from 0.x to 1.x, because the 1.x HTTP layer is `httpx2`, the maintained fork of `httpx`. The change is silent, so these names should be searched for deliberately in the test code.

```bash
rg -n -F -e respx -e pytest_httpx -e httpx_mock -e vcr -e MockTransport tests/
```